Some agents at a home-renovation estimator say how hard the model should work, and others say nothing. The developer has just added an in-house model ID to a self-hosted Claude Managed Agents server and needs both kinds of agent to work on it.

Three fields in the model's `models.settings` entry handle this. `effort_supported: true` declares that the model accepts an effort level. `effort_levels` lists the accepted ones, drawn from `low`, `medium`, `high`, `xhigh`, and `max`; it is required when the model has no built-in levels. `effort_default` is the level for a session whose agent names none; it is required when the model has no built-in default, and it must be one of `effort_levels`.

```yaml
models:
  settings:
    estimator-model:
      fast_supported: false
      effort_supported: true
      effort_levels: [low, medium, high]
      effort_default: low
```